Adding a Claude connector, which links Claude to an outside app or service, has two prerequisites. The first is a Claude account, signed in at claude.ai or in the Claude desktop app. The second is an account with the service being connected. That service is run by its provider, and the provider may require its own account or a paid plan. For some connectors the second account doesn't have to exist beforehand, since they let the user sign up with a Claude account while connecting.